**`url_not_in_prior_context`: meaning and fix**

`url_not_in_prior_context` tells an agent in Claude Managed Agents that `web_fetch` declined a URL because it had not yet appeared in the session in a place that counts. The tool began returning this error result on October 7, 2026. Places such as the system prompt or an attached document do not count. To clear the error, put the URL in the text of a `user.message` event, which makes it eligible for the agent to fetch.